Argo CD, or any similar tool that manages a Kubernetes deployment of self-hosted Claude Managed Agents, can undo your changes and restart what you stop during an upgrade. Turn off its automated sync before you stop running work. Two conditions must both hold before you turn it back on: everything runs again, and the tool's own source matches what you deployed.